**Verification Portal: accepting ZDR terms for a Claude API organization**

The Verification Portal is where an admin accepts the Platform Zero Data Retention terms, which a company needs in order to get Anthropic's end-customer eligibility list. When the organization that creates your user profiles is on the Claude API, the admin signs in at https://portal.anthropic.com/programs/platform-terms and selects the organization. If you use Amazon Bedrock, the starting point is AWS instead.